Retention data, user feedback, and the original problem hypothesis are the three things a founder hands to Claude when a minimum viable product (MVP) has gone through at least three iteration cycles without meaningfully approaching its product-market fit benchmarks. Together they form the input to a diagnostic that is run before the founder picks a next step. Anthropic describes this exercise in the MVP stage chapter of its guide "The Founder's Playbook: Building an AI-Native Startup."